A `null` value in a customer's `programs.efs` field is normal if the platform took away that customer's eligibility mark, and it needs investigation if the platform did not. Likewise, a 404 error when fetching the user profile named by a `user_profile.program_status_updated` event means the profile is gone. Both readings correspond to steps for ending Anthropic's Enterprise Frontier Safeguards (EFS) for a customer. A platform has three such steps available: it can move the traffic, remove the eligibility mark, or delete the user profile. The event itself arrives through organization webhooks, which exist only on Claude Platform.